**Q: Conditions for a mod in a local folder to count as the company's in Claude Code?**

A mod is a plugin that runs code inside Claude Code. One in a directory on the user's machine counts as your organization's only when all three conditions hold:

1. Managed `enabledPlugins` sets the mod's plugin to `true`.
2. Managed settings name the plugin's marketplace as a directory on the machine, by absolute path. An `extraKnownMarketplaces` entry does this and also registers the marketplace for the user.
3. The marketplace lists the plugin by a relative path, such as `./plugins/acme-guard`, so Claude Code loads it in place from that directory.

These managed settings cover the first two:

```json
{
  "extraKnownMarketplaces": {
    "acme-tools": {
      "source": { "source": "directory", "path": "/opt/acme/claude-plugins" }
    }
  },
  "enabledPlugins": { "acme-guard@acme-tools": true }
}
```